A city council's research office gets a request on Tuesday and owes an answer on Thursday: what do forty past vendor agreements and ordinances say about road-repair duties? Two staff members currently skim each document and paste passages into a shared note.

Anthropic's legal summarization guide fits the tool that their developer has been asked to build. It belongs to Anthropic's set of in-depth production guides for common Claude use cases, and it covers summarizing legal documents with Claude. The guide names two aims. One is extracting key information, which for this office means the passages on repair duties. The other is expediting research, which is what the two-day deadline demands. The developer should take that guide as the starting point for having Claude summarize the agreements and ordinances.